The smallest thinking budget the Claude API accepts for extended thinking (thinking type `"enabled"`) is 1,024 tokens. A request asking for less, such as 1,000, is under the minimum, and the budget must be raised to at least 1,024. The parameter involved is `budget_tokens`, and the 400 `invalid_request_error` that reports the problem reads:

```text
thinking.enabled.budget_tokens: Input should be greater than or equal to 1024
```